A paralegal who chats with Claude about weekend cooking and a side project is now configuring contract review for his department. He wonders whether bits of those chats will be used to fill in the team's setup.

The cold-start-interview skill of the commercial-legal plugin, from Anthropic's claude-for-legal repository, rules that out in its instructions. It tells Claude to build a fresh professional profile only from his typed answers and the documents he explicitly shares. Setup does not read his personal Claude history, unrelated conversations or his home-directory CLAUDE.md, and Claude is told not to fill gaps from ambient context, prior sessions or user memory.

If something relevant surfaces in the current conversation, such as the company name mentioned earlier, Claude is to ask before using it. Nothing personal is to go into the team practice profile unless he types it or approves it.